For a tabletop role-playing game, Claude acts as narrator and keeps notes on characters and plot threads between sessions. The developer also caches a lengthy rulebook prompt and wonders whether the note-keeping feature needs its own caching arrangement.

It needs none. The memory tool on the Claude API is a standard client tool, in the same group as the text editor and bash tools, and prompt caching has no special rule for it. This differs from web search, where enabling or disabling the tool invalidates the system and messages caches.

The game follows the ordinary pattern. It lists the memory tool with its other tools and adds `cache_control: {"type": "ephemeral"}` to the last one, which caches the whole tool-definitions prefix. It also keeps those definitions stable, since modifying them invalidates the entire cache, including the system level that holds the rulebook.